Travelers paste two troublesome things into a flight deal watcher: booking links stuffed with search options that run to 400 characters, and the occasional old `ftp://` address for a timetable. Neither opens with the Claude API's web fetch tool, and each has its own error code describing the form of the input.

The booking link returns `url_too_long`, because the maximum URL length is 250 characters. The timetable returns `invalid_tool_input`, which covers invalid input such as a malformed URL or a scheme other than HTTP or HTTPS. Both codes arrive as `error_code` inside a `web_fetch_tool_result` block of an HTTP 200 response. The app can read that field and ask the traveler for a shorter link in the first case, or a well-formed HTTP or HTTPS address in the second.